# How to open and work through the Readiness page in Claude for Government

The Readiness page in the Claude for Government organization admin portal lists what your organization still lacks before its members can use Claude, and it points to where each item gets resolved. It serves organization owners in two situations: setting up an organization for the first time, and finding out why users are unable to use Claude.

**1. Open the page.** In the organization admin portal, go to **Settings > Readiness**.

**2. Start with the first unfinished required step.** This step states why it is blocked. It then does one of two things. It may offer a button that takes you to the page where you make the fix, or it may name the party it is waiting on, with wording such as **Waiting on Anthropic** or **Waiting on your tenant admin**.

**3. Read the items under Also review.** Every other unfinished step is collected under the **Also review** heading, and each one carries its own reason. Look through these as well if members still can't use Claude.

**4. Come back when the dot appears.** An owner normally goes through Readiness once, during the organization's initial setup. After that, watch the **Settings** menu. A notification dot on it means that a required step is unfinished, and that is the signal to open Readiness again.